**Admin here. We never set `disableCommandPluginSources`, but users report that Claude Code blocks command-sourced plugins. We did turn on `allowManagedHooksOnly`, though surely that only touches hooks?**

It reaches further than that. In Claude Code managed settings, setting `allowManagedHooksOnly` alone has the same effect as `disableCommandPluginSources` when `disableCommandPluginSources` is unset. Claude Code then refuses to run the marketplace-declared command that produces a plugin with a `command` source.

Your users see this when they install or update such a plugin: it stops with `Command-sourced plugins are disabled by your organization's managed settings` and `The plugin was not installed or updated and its command was not run.` The route to consider for an affected plugin is publishing it from a source type that your policy allows.